The dashboard for a wind-farm maintenance reporter shows a red bar and nothing else. Yusuf Demir wants it to display which experimental setting was refused, plus an identifier for the failed call.

Both are in the `400` response that the Claude API returns when it rejects a value in the `anthropic-beta` header, where betas (experimental features) are named:

```json
{
  "type": "error",
  "error": {
    "type": "invalid_request_error",
    "message": "Unexpected value(s) `invalid-beta-name` for the `anthropic-beta` header. Please consult our documentation at platform.claude.com/docs or try again without the header."
  },
  "request_id": "req_011CcnGfC9fELffo2EALu4Wd"
}
```

The rejected name is inside `error.message`, set in backticks right after the opening words "Unexpected value(s)". The identifier is `request_id`, which starts with `req_`. It is a top-level field beside `error`, not a field nested within it, so the dashboard reads the two values from different levels of the body.